**From an empty machine to a desktop that Claude operates**

Getting Claude to operate a desktop through your own code starts with a display it can act on. Next come functions that perform actions such as capturing the screen, clicking or typing. A third piece reads each Claude API response, finds the requested actions and runs them through those functions. Finally, a loop returns the results and continues while Claude keeps asking for actions. These four stages (environment setup, action handlers, tool call processing and the agent loop) make up a self-built implementation of the computer use tool, `computer_toolset_20260801`, on Claude Platform.